Eight is the most persistent memories that one Claude Managed Agents (beta) session can attach. An agent that reviews the same project in a new session every week can use one of them to keep its notes from one session to the next. Behavior differs when tools run in a self-hosted sandbox in your own infrastructure. These cross-session memories are memory stores, declared in the session's resources as `type: "memory_store"`.